A config file at a film-festival submissions portal has a blank slot labelled "workspace identifier". The Go setup script is supposed to fill it after creating the Claude assistant's hosted workspace, but the developer isn't sure which returned value to write, or how to tell that creation failed.

The workspace is a Claude Managed Agents environment. In the Anthropic Go SDK, `client.Beta.Environments.New` takes a context first and the parameters second, and it returns two values: the environment and an error.

```go
ctx := context.Background()

environment, err := client.Beta.Environments.New(ctx, params)
if err != nil {
    panic(err)
}
fmt.Println(environment.ID) // env_...
```

Here `params` is an `anthropic.BetaEnvironmentNewParams` value holding the `Name` and `Config`. The error has to be checked before the result is touched. The value for the blank slot is `environment.ID`, and it is recognisable by its prefix, `env_`.